The mid-session arm of Anthropic's August 24, 2026 triage-agent test on Claude Sonnet 5 changed effort and added a tool partway through a cached session. It paid $0.23 USD per session in cache re-writes and cost $0.20 USD more than making the same changes right after compaction summarized the conversation, with a 95% confidence interval of $0.11 USD to $0.29 USD. Its average includes a cheap $0.82 USD session in which the model mis-called the search tool following compaction and got empty results. Excluding that session, the arm averages $0.98 USD.